**Q: I'm new to scVI and have only about 6,000 cells. What settings should I change for a dataset that small?**

A dataset of fewer than 10k cells counts as small in the scRNA-seq integration reference of the scvi-tools skill, in Anthropic's bio-research plugin. For that size it suggests a simpler, more regularized version of scVI, the model that learns a shared latent space with batch effects removed. Set `n_latent=10` for a smaller latent space, `n_layers=1` for a simpler model, and `dropout_rate=0.2` for more regularization. Training then uses `max_epochs=400` and `batch_size=64`.

```python
model = scvi.model.SCVI(
    adata,
    n_latent=10,         # Smaller latent space
    n_layers=1,          # Simpler model
    dropout_rate=0.2     # More regularization
)

model.train(
    max_epochs=400,
    batch_size=64
)
```